**Why Claude Code may drop earlier thinking and retry**

Claude Code v2.1.282 and later can resend a request once with the conversation's prior thinking left out, letting the session go on with no error on screen. The trigger is a refusal from the Claude API over a `redacted_thinking` block held in an earlier turn of the history, which the API couldn't accept. That refusal has status 400, and its text is ``API Error: 400 ... Invalid `data` in `redacted_thinking` block``.